**Two capabilities, two beta names**

Reminding a quiet Claude agent takes two separate abilities on the Claude API: seeing the progress updates Claude writes in thinking blocks, and sending a system instruction with `clear_at` that applies only until the next user message. Each has its own beta. Progress updates map to `thinking-display-updates-2026-08-18`, and turn-scoped system messages map to `mid-conversation-system-clear-at-2026-08-21`. Anthropic's Python example sends them together on each `client.beta.messages.create` call:

```python
betas=[
    "thinking-display-updates-2026-08-18",
    "mid-conversation-system-clear-at-2026-08-21",
],
```